**The one-hour lifetime of Zoom user access tokens**

One hour is how long a Zoom user access token stays valid, as stated by the Zoom plugin's Team Chat troubleshooting guide (anthropics/knowledge-work-plugins). After that point the app needs a fresh token. The guide's pattern checks whether the error message mentions expiry, calls a refresh function with the refresh token, and then repeats the failed request using the new token:

```javascript
// Implement token refresh
if (error.message.includes('token expired')) {
  const newToken = await refreshAccessToken(refreshToken);
  // Retry request with new token
}
```

The guide files this fix under the error "Token expired".